After an infrastructure change, a recipe-video platform's back end can no longer prove its identity to `auth.claude.com`. Engineers start decoding signed tokens by hand to spot the difference.

Claude Platform OAuth (beta) offers a faster route. The pushed authorization request (PAR) and token endpoints return `invalid_client` when the client ID is unknown or the client assertion fails a check. A client assertion is the short-lived JWT, signed by your own identity provider, that authenticates your OAuth app. The app's **Client authentication history** in the Claude Console names the check that failed.

The revocation endpoint, `https://auth.claude.com/v1/oauth/revoke`, behaves differently. It also answers `invalid_client` when it can't authenticate the app, but Client authentication history doesn't record that endpoint. For a failure there, the engineers need to compare the assertion with the required client assertion claims themselves.